Before examining TLS or routing for a failed request on a Claude Enterprise MCP tunnel, establish whether the client is connected to Anthropic. A Helm pod needs at least one connection to be Ready, so readiness of every pod is the test there. Docker Compose installs get a command instead, and whichever result it gives, passing included, has a case you must follow. That command is `doctor`, found in the troubleshooting case "The tunnel client never connects". On research preview tunnels, the step applies from release 3.0.0.